An office assistant built on Claude helps staff with their schedules through a hosted calendar service. Most of the service's actions are welcome, but the developer wants wiping the calendar and publishing it kept out of Claude's reach so that a person confirms those changes first.

A denylist in the MCP connector handles this. In this beta Messages API feature for remote Model Context Protocol servers, tools are enabled by default, so the `mcp_toolset` entry in `tools` only has to switch off the unwanted ones under `configs`:

```json
{
  "type": "mcp_toolset",
  "mcp_server_name": "google-calendar-mcp",
  "configs": {
    "delete_all_events": {"enabled": false},
    "share_calendar_publicly": {"enabled": false}
  }
}
```

All remaining tools stay enabled. Denylisting write or destructive tools is the recommended pattern for read-only assistants, and for products that want a human confirmation step before state changes.